A controller asks for her company's crypto gains to be calculated first in, first out, but she cannot recall which method is active today. She would like to see what is being replaced.

The tres-settings-management skill in the TRES Finance plugin for Claude Code has a rule for this called read before write. Before any mutation, meaning a GraphQL operation that changes data, the skill tells Claude to always fetch the current value of each setting being changed and to show a clear before/after comparison.

For her request, the setting is `costBasisStrategy`, and the read can be:

```graphql
query {
  admin {
    orgName
    organizationSettings {
      costBasisStrategy
    }
  }
}
```

The returned value is the "before" and `FIFO` is the "after". The rule applies to every setting, so a request that changes three settings calls for reading all three current values first.